**The Continue with Claude dialog box: first check when it's absent**

The **Continue with Claude** dialog box is what Claude shows people who add your connector under sign-up from your connector, a beta feature. It stays off for a listing until Anthropic turns it on at your request. When no dialog box appears, confirm first that Anthropic has turned it on. If Anthropic did so less than 2 hours ago, wait and then try again.